**Q: My old chats in the Claude add-in for Office vanished after Windows installed Microsoft 365 updates, and so did the skills I'd uploaded. Was that only me?**

You were not alone if this happened with the September or October 2026 Microsoft 365 updates. After those updates on Windows, some users were missing their chat history and their uploaded skills in the Claude add-in for Office (Claude for M365). The reported problem concerned Windows and affected some users, not all of them. Anthropic was working with Microsoft to solve the issue, and it pointed to steps that users and their IT teams could take in the meantime.